**Why a pinned Code session or an unchanged worktree disappeared in Claude Desktop on 3P**

A pinned Code session that vanishes, or an unchanged worktree removed together with its Git-ignored files, is expected behavior once Claude Desktop on 3P has a Code retention period. Removal may begin shortly after the period reaches the app, so old sessions can go early in a rollout. A user who opens a session has used it as far as the idle count is concerned. The key behind this is `codeSessionRetentionDays`, available since version 1.52386.0 and effective in third-party mode only.